**`agent_needs_input` (Claude Code `Notification` hook matcher)**

`agent_needs_input` triggers a Claude Code `Notification` hook, a shell command you configure in a settings file, in three cases. The first is a background session starting to wait on your input while agent view is open. The other two happen in a terminal session after you haven't typed for about six seconds: an agent team teammate's terminal setup question is shown (this requires Claude Code v2.1.248 or later), or auto mode's notice about classifier request charges is shown.